**No runner left without the proxy's address**

Because a session can land on any Claude Code self-hosted runner in an environment, moving to the Agent Proxy egress rule (the proxy is self-hosted and in public beta) means shutting down every runner and every orchestrator there that doesn't have the proxy's address. Expect running sessions to be interrupted. Do this after a test runner, if you use one, has passed its check, and bring up new runners only where the rule already applies. So that nothing new starts in the meantime, step one is to stop the orchestrator.